`iat` and `exp` are the issued-at and expiry claims of the Zoom Video SDK JWT. The Zoom plugin's Session Join Pattern guide sets `iat` to the current Unix time in seconds minus 30, then computes `exp` by adding `60 * 60 * 2` seconds to `iat`, which makes the token valid for 2 hours. In Python:

```python
iat = int(time.time()) - 30
exp = iat + 60 * 60 * 2  # 2 hours
```